The `unwrap()` method under `client.beta.webhooks` takes two inputs from a Claude Managed Agents webhook request: the raw body and the headers exactly as they arrived. It checks the HMAC signature and returns the parsed event. In the Python SDK with Flask:

```python
event = client.beta.webhooks.unwrap(
    request.get_data(as_text=True),
    headers=dict(request.headers),
)
```

The method sits in the SDK's beta namespace. Use it in place of hand-rolled verification, and in other SDK languages look for the `beta.webhooks.unwrap` binding.